**First time writing a config for `mcp-proxy`. Do I have to fill in logging, TLS and IP ranges, or can some be skipped?**

Of the proxy fields in the Claude Enterprise MCP tunnel stack, `routes` is the single required one. It has no default, so you always supply it. The value is a map in which each route name points to an address of the form `scheme://host:port`, and the address carries no path.

Fields such as `log_level` and `upstream.allowed_ips` have defaults and can be omitted. A route that uses `https://` does need one TLS setting: `upstream.tls.include_system_cas: true` or `upstream.tls.ca_file`.

Spell every key exactly. If the configuration holds a key that `mcp-proxy` doesn't recognize, the proxy doesn't start.